**Library documentation in Claude Code without Node.js, npm or npx**

A developer who has no local installation of Node.js, npm or npx can still bring current library documentation into Claude Code through a plugin that requires none of the three. It avoids them by connecting to a hosted remote MCP server, whose URL is `https://mcp.context7.com/mcp`. The server belongs to Context7, a service that fetches documentation and code examples from source repositories, and the connection is made by the Context7 plugin that Upstash maintains.